**When the card's address is not the business's address**

Sometimes the address on a payment method is not the primary place of business that receives Claude. A customer in that position who needs the Claude billing address to differ from the payment method address has to verify the business location with documents. The request, along with that proof, goes to Anthropic's Support team, and the accepted documents depend on whether the customer is in the US.